The Usage Policies (https://www.anthropic.com/legal/aup) and a customer's agreement with Anthropic together govern the purposes for which Anthropic personnel may access that customer's content. Access Transparency, the feature that records human views of covered content in the Compliance API Activity Feed, plays no part in setting those purposes. They hold in the same form whether the feature is enabled for the organization or not.